For an MCP client and server with no prior relationship, two authors, Paul Carleton and Aaron Parecki, judged URL-based Client ID Metadata Documents a better default than Dynamic Client Registration (DCR), which sends metadata to a register endpoint. Their change set the metadata documents at SHOULD and moved DCR to MAY. It was written up as SEP-991, a Model Context Protocol (MCP) proposal created 2025-07-07; later protocol changes appear in the current specification and its changelog, not in that proposal.